An IT coordinator at an academy trust keeps an inventory of what each Claude integration exposes. A teacher has asked for a curriculum resource integration, and he starts by recording its general-purpose tools, the ones not named after lessons, key stages, programmes, keywords or graphs.

The integration is the Oak National Academy connector, which brings Oak's free resources for England's national curriculum into Claude conversations. A tool is a named function that the connector offers to Claude. The Claude marketplace listing gives these seven among its tools:

```
browse-curriculum
explore-topic
fetch
download-asset
get-curriculum-model
get-changelog
get-changelog-latest
```

For his inventory, he notes that there are two separate changelog tools, `get-changelog` and `get-changelog-latest`. The listing gives the tools by name only, so he records the exact names and leaves the parameter column empty.